# Troubleshooting: Prove your domain won't finish

This entry covers the **Prove your domain** dialog box in the Claude Console. It can appear when you publish a Linked billing app (Claude Platform OAuth, beta) or change a live one, unless your organization has invoiced billing. The dialog box gives you a DNS TXT record to add, and **Check** tests it.

**The domain still reads Not proven.**
Your DNS change hasn't taken effect yet, which can take up to 48 hours. Close the dialog box and return later. If you were publishing, click **Publish app** again. If you were editing a live app, repeat the same edit. The Console hands you the same record until it expires.

**Check reports an expired record.**
Each record works for 30 days, counted from the first time the Console displayed it. Click **Get a new record**, then add that new record at your DNS provider.

**A message appears where the record should be.**
One example says that your organization already has 20 domain names. You can't go further until the issue is resolved. Contact Anthropic support for help.

**The dialog box names a domain you didn't edit.**
That is expected on a live app. Changing the homepage or any redirect URI makes the Console check all of the app's domains, edited or not. It lists each one that none of your organization's proven domains covers.

**The step never appeared while publishing.**
Publishing skips it when domains your organization proved earlier cover the homepage and every redirect URI that isn't local. Nothing is missing in that case, and those redirect URIs needn't be on the homepage's domain.